Three required settings and two runtime values make up the table of environment variables for a Zoom Video SDK app on macOS. The required ones cover the app credential pair (`ZOOM_VIDEO_SDK_KEY`), JWT signing on the server only (`ZOOM_VIDEO_SDK_SECRET`) and the token fetch URL (`VIDEO_SDK_TOKEN_ENDPOINT`). The runtime ones identify the session (`VIDEO_SDK_SESSION_NAME`) and give the display name (`VIDEO_SDK_USER_NAME`). This count of five comes from `skills/video-sdk/macos/references/environment-variables.md`, a file in the Video SDK skill of the partner-built Zoom plugin for Claude, in the GitHub repository anthropics/knowledge-work-plugins.